**Q: What cron format do Claude Managed Agents deployments accept, and is there a cap on how many I can have?**

Scheduled deployments use 5-field POSIX cron with minute granularity. The schedule also takes an IANA timezone name, and daylight saving time is handled by wall clock, meaning the expression follows local time in that timezone. The CMA API reference in Anthropic's launch-your-agent skill gives this example, which fires on Mondays at 07:00 Los Angeles time:

```json
"schedule": {"type": "cron", "expression": "0 7 * * 1", "timezone": "America/Los_Angeles"}
```

Scheduled deployments in Claude Managed Agents are limited to 1,000 per organization. After creating one, read `schedule.upcoming_runs_at` in the response to confirm the run times.